Working in the running install's directory while setting up its replacement risks overwriting that install's files. For this reason, the second install in an MCP tunnel certificate option change in Claude Enterprise gets a fresh directory. It also needs a name of its own, which goes in place of `mcp-tunnel` throughout that install's steps and commands. That name is called another install name.